Two tool invocations during an eval case, each returning a result, add four entries to the trace that hillclimb expects, because every call and every result stands alone in the list.

```ts
{role: "tool_call", name, content}
{role: "tool_result", content}
```

The first shape records which tool was invoked along with its arguments, and the second records what came back. A flat list of such entries, alongside the system, user and assistant ones, is a `Turn[]`, and the built-in hillclimb adapter reads it directly from `traces/<id>.json`.